The maker of a tide and weather briefing for anglers switched off the agent's ability to execute scripts and locked down the container's outbound traffic. He concludes that Claude can neither run code in a page nor read the machine's disk.

Two kinds of URL get around both measures in the browser toolset (beta, Python and TypeScript SDKs). A `javascript:` URL runs script in the current page, even when `javascript_exec` is off. A `file:` URL lets Claude read files on the browser host. Egress rules on the container stop neither one.

Since the SDK doesn't check a URL's scheme, his driver, the code that operates the browser, must refuse every scheme it isn't meant to open, these two included. Most drivers need only `http` and `https`. A URL policy, passed as `url_policy` in Python or `urlPolicy` in TypeScript, can allow just those schemes for `navigate`.